To make shell commands from the Claude Code command-line tool respect the hostnames in **Allowed network hosts**, a Claude for Government administrator turns on Claude Code's sandbox. This works on macOS, Linux, and WSL machines able to run it; where a machine cannot, commands may execute unsandboxed. Unless the administrator changes it, the value is **Left to the device**. The control to set to **On** is **Shell command sandbox** on the **Config** page, shown to agencies with Claude Code early access.